**Creating breakout rooms as the host in a Zoom Windows app**

A host who wants to add breakout rooms through the Zoom Windows Meeting SDK has two options: add them one at a time or add several in a single call. Hosts are given the Creator role, represented by an `IBOCreator` pointer. The Zoom plugin example (anthropics/knowledge-work-plugins) passes a room name to `CreateBO` for the single case and a list of names, typed `IList<const zchar_t*>*`, to `CreateGroupBO` for the batch case. Success or failure comes back as a bool either way.

```cpp
success = creator->CreateBO(L"Discussion Room 2");   // single room
success = creator->CreateGroupBO(roomNames);         // batch
```